`error.details.error_code` is the location in the response body where the Claude API's Remove User endpoint (`DELETE /v1/organizations/users/{user_id}`) reports its own error codes, such as `cannot_remove_last_member` or `concurrent_membership_change`. Those codes are not the only failures possible: like any method in the API, Remove User can also return the general HTTP errors.